**Reducing support volume for the biggest customer group**

Fewer support tickets and a better experience for the largest group of customers can come out of persona research that Claude has already completed. Continuing that conversation, a team has Claude look at what the biggest segment writes to support about most often. Claude can then match the three leading problems to product changes that would eliminate them. The resulting fixes are quick wins, found through a follow-up prompt to Claude's customer persona analysis.